**Q: dd-meeting-prep workflow: what are the steps?**

There are five, in a fixed order. The dd-meeting-prep skill, in the private-equity plugin of Anthropic's anthropics/financial-services repository, prepares a user for a due diligence meeting as follows:

1. **Meeting Context:** Claude gathers the context by asking the user about the meeting.
2. **Generate Question List:** Claude drafts questions organized by priority and topic.
3. **Benchmarks & Context:** Claude supplies relevant benchmarks for each key topic.
4. **Red Flags to Probe:** Claude flags specific areas to dig into, based on what is known.
5. **Output:** Claude produces the one-page meeting prep document.

Context comes first because the structure of the question list depends on the type of meeting.